**What are the adoption gates called, and when do I write them down? This is my first cost-reduction search on a Claude app.**

There are three: quality band, cost margin and mechanism. Quality band means the held-out score stays within a named band of the incumbent, your current configuration. Cost margin means strictly cheaper beyond a registered margin at the stated pricing basis. Mechanism means the cause of the saving you predicted shows up in the measurements. Register all three before round 1 of the eval-driven search. They apply to every candidate change, whether a prompt edit, an effort cut or a model swap, and all three must pass. A candidate that clears only two is not adopted.